**`actor.user_id` and `actor.email_address` in the Claude for Government Compliance API**

`actor.user_id` and `actor.email_address` are fields inside the `actor` object of an audit event returned by the Compliance API, the read-only audit feed of Claude for Government. They name the person who performed the action whenever that person is one of your own users, and sign-in events are included. An action by Anthropic personnel or automated systems is reported differently: its actor type is `anthropic_actor`, and by design it carries no individual identity.

```json
"actor": {
  "type": "user_actor",
  "user_id": "usr_00000000-0000-0000-0000-000000000000",
  "email_address": "person@agency.example.com"
}
```